# Setup policy by environment for a project on the Claude API

Our code runs in four places. This policy states how each one installs `ant`, the Claude Platform CLI, or what it uses instead of a CLI sign-in.

## macOS laptops

Use Homebrew with `brew install anthropics/tap/ant`, or use the install script shown under Linux, which supports macOS as well.

## Linux workstations

Run the install script:

```bash
curl -fsSL https://platform.claude.com/install/ant.sh | sh
```

## Windows laptops

Install inside Windows Subsystem for Linux (WSL) with the same curl command. Anyone who signs in with the CLI from WSL must run project code from WSL too. That is how the code finds the sign-in.

## Optional route: building from source

Developers with Go 1.26.11 or later may build the CLI themselves:

```bash
go install github.com/anthropics/anthropic-cli/v2/cmd/ant@latest
export PATH="$PATH:$(go env GOPATH)/bin"
```

The second line is needed only when `$(go env GOPATH)/bin`, the directory that receives the binary, is absent from `PATH`.

## CI jobs and servers

Signing in with the CLI (`ant auth login`) opens a browser and is the recommended method for local development. It is not our method for automated environments. Jobs in CI, and services on a server that has an identity provider, authenticate to the Claude API with Workload Identity Federation. A new pipeline should have federation set up before its first Claude API call.